# The surface-access decision in Claude Enterprise

A *surface* is a place where members of an organization use Claude. A Claude Enterprise contract can include several, such as Claude chat, Claude Cowork, Claude Code and Claude for Microsoft 365. Once an admin has created groups, the access decision asks which surfaces each group gets and when each one is phased in.

No formula produces the answer. It is a judgment call that rests on two main considerations.

The first is whether the surface changes the group's daily work. Under most Claude Enterprise contracts, every covered surface is available to switch on, but coverage is not a reason to grant it. The grant should follow what the group needs and will use.

The second is whether the rollout objective calls for holding a surface back. An organization may want to pilot Claude with one team before other members get access, or a group may have to wait on a review before it receives a particular surface.

The cost of changing the decision later is uneven. Adding a surface is cheap, because a grant is a role setting that can be added at any time. Removing one is the expensive direction. A group that has built its workflows on a surface loses a tool it relies on in the middle of its work, and the admin has to manage that change with the affected members.

These group-by-group choices take effect for members on Custom roles, who get a surface only when it is on organization-wide and granted to their role. Members on the built-in roles get every surface that is switched on for the organization.